Any Claude Tag transcripts that must be kept need exporting ahead of a Slack channel's removal, which permanently deletes the channel's settings, sessions, memory, and other Claude Tag data. In Terraform, that means doing the export while the `anthropic_beta_claude_tag_slack_channel` resource block still exists, ahead of the apply that destroys it. Anthropic's Terraform provider performs the removal through the beta Claude Tag API, for Claude Enterprise organizations only. In those transcripts, the channel is identified by its agent ID.